**`plan` permission mode in Claude Code**

`plan` is a Claude Code permission mode built around exploration. While it is active, Claude reads files and runs shell commands to explore, as the session allows. The CLI and the VS Code extension show this mode under the label Plan. It is one of six permission modes, the settings through which Claude Code controls how tool calls are approved.